**Edits that leave cached tools and instructions intact**

A support bot on the Claude API carries a long system prompt and many tool definitions, both cached. Its requests differ constantly: the user text varies, some include screenshots, and the code adjusts tool-selection behavior per call. None of this forces the tools or system prompt to be written to cache again, and only the messages cache is invalidated. The three changes with this limited cost are message content, images and `tool_choice`.